**Running a brand's website: designed in advance compared with directed through Netomi's Cortex**

Justin Wexler, President of Netomi, contrasts how digital teams work today with how he says they work when the experience itself can reason. The second case refers to Netomi's Agentic Digital Experience (ADX), which adapts a site to each customer as they browse, and to Cortex, the Claude-powered interface in the ADX Studio product.

| Question | Today, in Wexler's description | When the experience can reason, in Wexler's view |
|---|---|---|
| What does the team work on? | Designing pages, mapping customer journeys, and optimizing individual conversion points | Defining what the brand stands for, what it wants to achieve, and the trade-offs it is willing to make |
| When is the experience shaped? | Long before customers arrive | As customers explore, when ADX adapts the experience around them |
| How is the web organized? | Around pages, menus, and journeys designed in advance, as it has been for thirty years | As a digital world closer to a video game, which is his prediction |

In the new arrangement, Wexler says teams do three things in Cortex. They direct the intelligence behind the site, they explore how it behaves in different circumstances, and they refine their priorities over time. ADX then weighs competing priorities across marketing, commerce, and service while customers explore.

The last row is a forecast. Asked what a brand's website will look like a few years from now, Wexler said he thinks the very idea of a website is going to change. He pictures a world that responds to what the customer is doing, remembers what has happened, and keeps evolving as the customer explores.